A tech lead is reviewing a pull request that adds a hotel-specific display to his team's commerce agent. The author has placed the new types inside the shared agent package, and the lead wonders whether that matches the reference design.

It does not match what the anthropics/commerce-agents repo does. The repo has seven vertical presentation extensions, which are industry-specific UI components built as a `PresentationExtension`, across travel, telecom and entertainment. Every one of them keeps its types and its card in its own vertical, and nothing is added to a core package.

The lead can point the author to `examples/travel/api/occupancy.py` or `examples/telecom/api/plan_matrix.py` as models. To follow them, the author moves the types and the card into the hotel vertical's own code and passes the extension to `ShoppingAgent` or `MerchantAgent` as `extra_presentation_tools`.